An engineer maintains an admin panel for a travel itinerary service. Support staff paste in a job's ID and want to see what state it is in and how much it has used. So far he has pieced this together from application logs.

Each job is a Claude Managed Agents session, a single run of an agent, so the platform can report on it directly. In the TypeScript SDK, the beta method `client.beta.sessions.retrieve` takes the session ID and returns the session's details, among them `status` and `usage`.

```typescript
import Anthropic from "@anthropic-ai/sdk";

const client = new Anthropic();

const session = await client.beta.sessions.retrieve("sesn_011CZxAbc123Def456");
console.log(session.status, session.usage);
```

The ID `sesn_011CZxAbc123Def456` is an example value, which the panel replaces with the ID that staff enter. One value that `status` can take is `"terminated"`. A single call supplies both fields that the panel shows.